After a sales call, a rep may have rough notes or a full transcript and need an organized record, a list of action items and a follow-up drafted. Claude's Sales plugin covers that step: it turns either notes or transcripts into a structured summary with action items and draft follow-ups attached. The command for this job is:

```
/call-summary
```